**Why a file listing stops at 20 files**

Asking the Claude Files API for uploaded files returns no more than 20 when the page size is left unset, starting from the most recent upload. The endpoint delivers results in pages, so older files can be on later ones. A single request can return as many as 1,000 files if the `limit` parameter is raised. In Python, the method that makes this list request is `client.files.list()`:

```python
import anthropic

client = anthropic.Anthropic()
print(client.files.list())  # up to 20 files, newest first
```